**I throw away the partial output whenever Claude Opus 5.6 returns `stop_reason: "refusal"`. Where do I put the note that explains the stop to the model?**

Since you kept none of the stopped response, append the note as a `text` block at the end of your last `user` message. The note is the text that tells Claude Opus 5.6 a safety classifier stopped it, that the content must not be produced again, and that it should assume the stop was right.

The placement differs if you keep some of the stopped response. In that case, the note goes in a `user` message after that response. Begin the message with one error `tool_result` block for each tool call that didn't run.